# Same thread or new thread? Choosing where to continue in Claude Tag

When Claude Tag (Claude working in Slack channels and DMs) stops and posts an error, you either continue in the thread you're in or open a new one. The message tells you which.

**Stay in the thread for most mid-task stops.** A session is the run of work behind a conversation. When one starts and then stops partway through, the work is still there for most messages, and the same thread picks up where it stopped. A disconnect is the exception for the work itself: anything that existed only on the machine running the session can be lost.

**Stay in the thread after credits are added.** If the turn stopped because your organization's usage credits couldn't cover it, adding credits in claude.ai won't restart anything. Someone has to mention Claude in that thread, and the retry continues with the thread's conversation and context.

**Stay in the thread after one failed clone.** "Claude couldn't clone a repository for this session" is transient when it happens once, for example from a GitHub rate limit. Give it a few minutes, then mention Claude there. A repository that fails every time usually isn't granted for the channel or needs its connection reconnected, which is your admin's job.

**Leave the thread when it's too long.** The message reads:

> This conversation is too long for me to process and I couldn't finish this turn — please start a new thread to continue.

The thread has outgrown what one session can hold and will stay that way, so retrying there can't succeed. Start a new thread, and paste in a summary of where you left off if you like. In a DM the message ends "Click *New Chat* in the top right to start a fresh session".